A chess federation's tournament software needs Claude to lay out standings in a spreadsheet and to apply the federation's own tiebreak procedure. Expecting Anthropic's document helper and the home-written procedure to be configured in different ways, the developer sketches two separate settings objects.

One list covers both. On the Claude API, Agent Skills, the packages of instructions and resources that Claude draws on when relevant, are named in `container.skills`. Every entry carries two identifying fields, `type` and `skill_id`, and pre-built and custom Skills are declared in exactly this same way.

The request to `claude-sonnet-5-5` therefore gets two entries. One has the `skill_id` `xlsx` for the pre-built Excel Skill, and the other points to the tiebreak Skill, which the developer first uploads through the Skills API (`/v1/skills` endpoints). The code execution tool also has to be in the request, because its container is where both Skills run.